**We still run `claude-sonnet-4-6`. Too old for Dreams?**

It's supported. When you create a dream in Claude Managed Agents (research preview on the Claude API), the model you name runs the dreaming pipeline, the process that turns a memory store and past transcripts into a reorganized store. Only select models are supported:

- **Fable:** `claude-fable-5-2`, `claude-fable-5-1`, `claude-fable-5`
- **Opus:** `claude-opus-5-6`, `claude-opus-5-5`, `claude-opus-5`, `claude-opus-4-8`, `claude-opus-4-7`
- **Sonnet:** `claude-sonnet-5-6`, `claude-sonnet-5-5`, `claude-sonnet-5`, `claude-sonnet-4-6`
- **Haiku:** `claude-haiku-5-5`

Pass one of these thirteen IDs as the `model` parameter. A Claude model missing from this list is not supported for dreaming.